**How to Build a Worktree-Creation Slash Command in Claude Code**

A Git worktree is a complete copy of a project in a separate directory, tied to its own branch. Worktrees give parallel Claude Code instances isolated places to work. Claude Code can create them for you, and a custom slash command saves you from pasting a long setup prompt each time.

**1. List the setup steps.** The prompt needs to ask Claude Code for three things:

- Create a new Git worktree in a specific folder, such as `.trees`, and stop if it already exists.
- Symlink dependencies that Git doesn't track, such as `.venv`.
- Launch a new VS Code instance in that directory with the `code` command.

**2. Save the prompt as a command.** A custom slash command is a `.md` file placed in `.claude/commands`. Create `.claude/commands/create_worktree.md`, with wording along these lines:

```markdown
Create a new git worktree named $ARGUMENTS in the .trees folder.
If it already exists, stop.
Symlink .venv into the new worktree.
Launch VS Code in the worktree directory with the "code" command.
```

**3. Leave the name as a placeholder.** Claude Code replaces `$ARGUMENTS` with whatever you pass to the command, so the file contains no fixed worktree name and serves every feature.

**4. Run the command.** In Claude Code, type the command followed by a name:

```
/project:create_worktree feature_a
/project:create_worktree develop
```

The first line creates a worktree named "feature_a". The second creates a worktree named "develop".

**5. Start working.** In the VS Code window that opens, run a Claude Code instance and give it its task.